**A prompt that stays above the clearing trigger**

Large outputs from background jobs pile up in a conversation, and context editing never brings the prompt back under its `input_tokens` trigger. The reason is that results of async calls are exempt from `clear_tool_uses_20250919`, even for calls that finished long ago. While the prompt sits over that default trigger, one ordinary result arriving can mean one older result cleared, with a cache invalidation each time. On the Claude Messages API, the setting that reduces this churn by clearing more at once is `clear_at_least`.